**Q: I installed the litigation-legal plugin and figured the weekly stuff would just start running by itself, with Gmail hooked up out of the box. Did I miss a setting?**

You didn't miss one; neither integration comes with the plugin. Several features of the Litigation Counsel Plugin in anthropics/claude-for-legal reference Gmail and scheduled-tasks integrations, but these require MCP servers configured in your own environment, and they are not bundled. No automatic scheduling is shipped, so the README advises setting a recurring calendar reminder to invoke the weekly commands. The plugin still runs end-to-end without either integration, which the README calls additive. When they are absent, outputs are written to files that you send manually.